**Q: I'm brand new to this and haven't written an MCP server yet. Can I still try the `/create-docker-mcp-tunnel` command?**

Yes. The command, part of the mcp-tunnels plugin in anthropics/claude-plugins-official, has Claude ask you which server the tunnel should expose, and there are two answers.

With "Use the sample server", Claude scaffolds a small FastMCP server as a Docker Compose service called `hello-mcp` and routes the subdomain `echo` to it. With "I have an MCP server already", Claude collects that server's reachable address and picks a route subdomain with you, for example `wiki`.

The route subdomain is the first part of the hostname Claude later calls, `<subdomain>.<tunnel-domain>`, so the sample server ends up at `echo.` followed by your tunnel's domain.